Anthropic Interviewer participants may hear from Anthropic by email after a session. Under the terms for sessions completed on or after March 23, 2026, Anthropic may send messages that share published findings or insights from the research interviews in which the person took part. Anthropic Interviewer is the research survey tool that runs on the Claude Free, Pro and Max plans.